**Runbook: restarting a remote session export after the job was down**

Use this runbook when a job that copies Claude Enterprise remote session transcripts from the Compliance API has stopped for a while. Remote sessions run in the cloud, for example Cowork sessions started on claude.ai web or mobile. Calls need a Compliance Access Key with the `read:compliance_user_data` scope.

1. **Find the last completed run.** A run counts only if it reached a `null` `next_page` and you fetched its transcripts. Subtract about 2 hours from its start time. Ignore the newest `updated_at` in your store: that value can lag the real activity, by 1 hour or more in a long turn, and one session's time can be saved after another session's later time.
2. **Check the age of that timestamp.** The first page of a poll accepts `updated_at.gte` or `updated_at.gt` only within the last 30 days. If the break was longer, list every session once in the default order. That listing counts as a run, and polling resumes from it.
3. **Poll.** Results arrive least recently active first and can include sessions last active shortly before your timestamp.

```bash
curl --fail-with-body -sS -G \
  "https://api.anthropic.com/v1/compliance/apps/sessions/remote" \
  -H "x-api-key: $ANTHROPIC_COMPLIANCE_ACCESS_KEY" \
  -H "anthropic-version: 2026-10-21" \
  --data-urlencode "order_by=updated_at" \
  --data-urlencode "updated_at.gte=2026-12-03T08:00:00Z" \
  --data-urlencode "limit=500"
```

4. **Page to the end.** Send each `next_page` value back as `page`, leave the other parameters unchanged, and stop at `null`.
5. **Merge.** The overlap repeats sessions, and a session that is active during the run can appear twice. Keep the latest entry per `id`, download the transcript again even when `updated_at` looks unchanged, and deduplicate messages on `id`.
6. **Retry a 503 with backoff.** One session with unreadable tags fails the whole request this way.